**Q: MCP listen filter: which flag gets me which notification?**

A: For a `subscriptions/listen` request in Model Context Protocol (MCP) version 2026-07-28, the three boolean fields of the `SubscriptionFilter` (sent as `notifications` in the params) map one to one onto list-change notifications:

- `toolsListChanged: true` opts in to `notifications/tools/list_changed`.
- `promptsListChanged: true` opts in to `notifications/prompts/list_changed`.
- `resourcesListChanged: true` opts in to `notifications/resources/list_changed`.

A client that wants all three on its stream sends:

```json
"notifications": {
  "toolsListChanged": true,
  "promptsListChanged": true,
  "resourcesListChanged": true
}
```

Each flag stands alone, so asking for tool list changes does not bring prompt or resource list changes with it. Updates to particular resources are requested separately, through the `resourceSubscriptions` array of URIs, and arrive as `notifications/resources/updated`.